A verifier that polls the Compliance API Activity Feed, sees a fresh Access Transparency event and immediately calls `GET /inclusion` may receive `404`. The right response is a short delay followed by a retry. In the transparency log (beta), an inclusion proof shows an event's presence under a signed checkpoint, and none is available until a published checkpoint covers that event's position. The wait is normally very short, since growth of the log is what triggers the publication of a new checkpoint.